**Retiring a pipeline along with its owner**

A data team on Claude Platform is shutting down a nightly pipeline in the same week that the engineer who built it leaves. The pipeline authenticates with a service account key, meaning a key that acts as a non-human identity. Removing the engineer from the organization won't end that key, even though the engineer created it. The step that does end it is aimed at the identity behind the key: once the service account is archived, its keys no longer work.